**How do I tell whether a particular endpoint or Claude model falls under EFS on Google Cloud?**

Check it against the setup guide that your Anthropic account team provides. Enterprise Frontier Safeguards (EFS), in beta on Google Cloud's Agent Platform, covers only the endpoints and models that the guide lists. Anything missing from it is outside EFS, so check both the endpoint that you call and the model that you request. One exclusion you can note without the guide is batch prediction, which EFS doesn't cover. If an application mixes listed endpoints with batch prediction jobs, the batch portion has no EFS coverage. Google's EFS documentation is also a place to see supported models.